**Lab exercise: stand up a token issuer**

In this exercise you create a signing key for self-hosted Claude Managed Agents and publish its public keys, so that MCP servers and gateways (the receivers) can verify the tokens that name your agents.

*Before you begin.* Self-hosted Claude Managed Agents requires access, which you request from your Anthropic account team. If your Claude Console organization has access already, sign in to the Claude Console and switch to that organization. You also need the extracted server archive.

*Part 1: pick an issuer URL.* Decide which candidates are valid.

- `https://agents.example.com/` fails because of the trailing slash.
- `https://example.com/agents` fails because it has a path.
- The server's own address fails, as the server doesn't serve keys at the paths that receivers fetch.
- `https://agents.example.com` on a static web host passes, provided you can keep the hostname.

*Part 2: generate the key.* Work from the top of the extracted archive:

```bash
mkdir -m 700 agent-identity
openssl genpkey -algorithm RSA -pkeyopt rsa_keygen_bits:2048 -out agent-identity/signing-key.pem
```

*Part 3: export the public keys.*

```bash
CMA_AGENT_IDENTITY__ISSUER=https://agents.example.com \
CMA_AGENT_IDENTITY__KEY_FILE=./agent-identity/signing-key.pem \
  ./cma-server export-issuer -out issuer-files
```

Confirm that files appeared under `issuer-files/.well-known/`.

*Part 4: publish.* Put `issuer-files` at the root of the issuer's hostname, and have the web host serve it with the content type `application/json`.

*Caution.* Don't run parts 2 and 3 a second time for practice on a deployment that is in use. A repeat can overwrite the key and publish a different one, after which receivers refuse the tokens that your servers sign.